Per-message effort is the append-only form for changing effort partway through a conversation on the Claude API. Prefer it to changing the top-level effort setting of the request. A top-level change is a change to a request setting, and such changes can restart the prompt cache, the stored prefix that lets later calls skip reprocessing.